The "iterate" example data lives at `managed_agents/example_data/iterate` in Anthropic's claude-cookbooks GitHub repository. It is a test fixture for Claude Managed Agents, Anthropic's hosted runtime for stateful, tool-using agents. The fixture consists of `calc.py`, which has three planted bugs, and `test_calc.py`, whose three assertions catch those bugs. `CMA_iterate_fix_failing_tests.py` uses these files, and the agent's task there is to get the tests passing. The fixture's README carries the title "Iterate, get the tests green".